**Why AI answers come out generic, and the remedy a course teaches**

When an AI knows nothing about a scientist's work, its replies tend toward the generic. The fix is to supply the background it lacks, namely the research, the methods and the goals, and to arrange for that background to carry over from one session to the next. Both the diagnosis and the method are taught in Claude Academy's AI Fluency for Scientists (beta), in the part titled "Give AI the context and goals it needs."